Keeping context from leaking between clients or matters is the reason that the AI Governance Plugin (`ai-governance-legal`) in Anthropic's claude-for-legal GitHub repository has matter workspaces, which isolate each client or matter. The feature applies only to private practices that serve multiple clients. Five options control it (new, list, switch, close and none), all under the `matter-workspace` command:

```
/ai-governance-legal:matter-workspace
```